**The Manage plugins dialog in the Claude Code VS Code extension**

The Manage plugins dialog in the Claude Code VS Code extension shows a form after a plugin is installed. That form asks for `userConfig` options, the settings a plugin declares, that are unset, marked `required`, and without a `default` value. The remaining options are set by opening the plugin's options form. Before v2.1.285, installing through this dialog showed no options form, and on those versions the values are set from a terminal session:

```text
/plugin configure <plugin>@<marketplace>
```